Instructions that leave the desired behavior implied deserve a second look when an application leaves Claude Haiku 3 or Claude Haiku 3.5 behind. Starting with Claude 4, models need explicit direction and communicate more concisely and directly, and Claude Haiku 5.5 belongs to that group. A prompt written for an older Haiku model may therefore need to state outright what it wants. For this reason, the Claude Haiku 5.5 migration from these two models includes a review of prompts.